The automated reviewer on a tech lead's pull requests is right most of the time, but his engineers have started ignoring it because so many comments are useless. He wonders whether rewriting its instructions again will fix things.

Warp, the AI-powered terminal company, went through this with its internal code review agent, as described on claude.com on August 26, 2026. Its engineers complained that the agent made unhelpful comments and produced low-quality output. A first-pass prompt that gets 80% of a task correct can still be noisy and annoying for users. Warp tried two stopgaps. Manually rewriting the prompt based on observed code review failures made the output more usable but didn't scale. Improving context files like AGENTS.md also helped but was far from a complete fix. Warp went on to build a framework based on Agent Skills, in which feedback accumulates over time.